A food-truck ordering platform lets Claude diagnose menu-sync failures inside a container. During one session an environment dump includes a database password, and the next morning nobody can say which commands were run.

A container provides isolation, and the Claude API's bash tool (`bash_20250124`) calls for further controls beyond it. Two of them cover this incident.

First, log every command and its output, so the team can audit what ran. Since the application executes each command itself, it is the place where that record gets written.

Second, redact credentials and other secrets from output before returning it to Claude. Output reaches Claude only through the `tool_result` block the application sends in its next request, so the password has to be removed from the text before that block is built. The platform adds a redaction step between running a command and returning its result.